**Q: Remove the default Claude Code managed settings: which call?**

Send a `POST` with `null`. In the beta Claude Code Managed Settings API, the update endpoint for the default settings sets them, replaces them, or clears them when given `null`:

```
POST /v1/organizations/claude_code/managed_settings/rbac_group_default
```

To read what is currently stored, use `GET` on that path:

```
GET /v1/organizations/claude_code/managed_settings/rbac_group_default
```

These default settings are the ones that members who belong to no RBAC Group in `rbac_group_order` receive in `rbac_groups` mode. Clearing or creating them is refused if the organization has reached its settings history limit, the cap on stored versions of its settings documents.